The OpenShell gateway, used by the `openshell/` self-hosted sandbox demo in anthropics/claude-quickstarts to run sessions in NVIDIA OpenShell sandboxes, has a log and a config file that matter when debugging. On Linux its log is read with:

```sh
journalctl --user -u openshell-gateway
```

Its config file is `~/.config/openshell/gateway.toml`, which opens with:

```toml
[openshell]
version = 2
```